You can prevent big uploads from tripping the Inference hooks circuit breaker in a Claude Enterprise organization by matching file frames to what the AI security server will take. The problem arises with **Send file content** on (file checks are in beta) and a server that rejects large bodies. After a trip, **Failure handling** determines whether prompts and files fail or pass uninspected. Ideally the server accepts the full request size. If it cannot, keep frames below its limit by lowering **Largest file size (MB)**.